**Q: Lead agent plus subagents in one Claude Managed Agents session. I narrowed the web domain lists on the session. Do the subagents follow?**

For the domain lists, yes. In a multiagent session on Claude Managed Agents (beta), when a session tools update sets new `allowed_domains` and `blocked_domains` on the web tools of the agent the session runs, those lists apply to every other agent too. Each agent picks them up from its next turn. (Java and PHP name them `allowedDomains` and `blockedDomains`; C# and Go use `AllowedDomains` and `BlockedDomains`.)

The other agents' enabled tools and permission policies stay as they were. Turning off a subagent's `bash` or moving its `write` tool to `always_ask` means updating that agent and then starting a new session. The session must be `idle` for the tools update.